The Security posture results response from the Compliance API (`GET /v1/compliance/organizations/{organization_id}/security_posture`) leaves out some security controls and does not name the ones it omits. An omitted control must not be counted as Passed. Each entry has an `id`, and comparing those values with the same organization's earlier responses reveals a control that used to be listed and is now missing. That comparison has a limit: a control that has never appeared in any response stays undetected.